**Adding a new plugin to claude-tag-plugins**

The CONTRIBUTING.md of anthropics/claude-tag-plugins, the repository of @claude plugins for SaaS services, lists six steps for adding a plugin:

1. Copy an existing plugin directory as a starting point.
2. Update `.claude-plugin/plugin.json` with the new service's name, description and version.
3. Write `SKILL.md`, covering the connection guide, core operations, pagination and error handling.
4. Add reference docs under `references/` as needed.
5. Add executable scripts under `scripts/` if the skill is richer for them.
6. Add a row to the plugins table in the root `README.md`.